**How to set up a project-scoped stdio MCP server that saves state in Claude Code**

These steps apply to a stdio server, a Model Context Protocol (MCP) server that Claude Code spawns as a local process. The example is a Python script that keeps a lock file.

**1. Reference the script with a default value.** Claude Code sets `CLAUDE_PROJECT_DIR` for the server it spawns, but the variable isn't part of Claude Code's own environment. Expanding it in `command` or `args` of a project-scoped `.mcp.json` entry therefore requires a default:

```json
{
  "mcpServers": {
    "myserver": {
      "command": "python",
      "args": ["${CLAUDE_PROJECT_DIR:-.}/server.py"]
    }
  }
}
```

Local- and user-scoped entries in `~/.claude.json` follow the same rule. If you later ship the configuration in a plugin, plain `${CLAUDE_PROJECT_DIR}` is enough, since plugin-provided MCP configurations substitute it directly.

**2. Read the variable inside the server.** In the running process the variable is present, so paths can be resolved independently of the working directory:

```python
project_dir = os.environ["CLAUDE_PROJECT_DIR"]
```

A Node server reads `process.env.CLAUDE_PROJECT_DIR`.

**3. Clean up quickly at shutdown.** On disconnect, such as the end of a session, Claude Code signals the server and allows only a short wait before forcing it to stop. Saving state and removing the lock file must be triggered by the platform's signal and must finish in that time. On macOS and Linux the order is `SIGINT`, then `SIGTERM` if the process survives 100 milliseconds, then `SIGKILL` after another 400 milliseconds. On Windows the cue is stdin closing, and the process tree is ended if the server is still running 300 milliseconds later.